`ecosystem-informed-outreach-writer` is the email-drafting skill in the Crossbeam Skills plugin for Claude. It writes outbound emails, which the marketplace listing calls "rep-quality", as well as sequences of 1, 3 or 7 emails. The skill serves sales, partnerships and GTM (go-to-market) motions. The motions it covers include cold, warm/intent, re-engagement, expansion, event follow-up, referral and partner-angle outreach.